**Named sections and a length limit in a briefing prompt**

Named sections and a length limit are two reasons the "Daily bookends" morning briefing prompt works well in Claude Cowork. Listing the sections (on fire, due, waiting on me, top three) gives the briefing a fixed shape that can be scanned in thirty seconds. The limit, written as "Keep it under a page," makes the result something the user will actually read and keeps it from turning into another inbox.